Ravi is an embedded developer comfortable with plain C++ and simple text config files. He has been asked to capture audio and video from Zoom meetings in containers running more than one Linux distribution, and he would like a working example to read before writing anything.

The Zoom plugin's `meeting-sdk/linux` skill lists Zoom's official Raw Recording Sample for the Meeting SDK on Linux, found in the GitHub repository zoom/meetingsdk-linux-raw-recording-sample. The skill describes it as a traditional C++ approach configured with a config.txt file. It demonstrates the complete raw data workflow, the PulseAudio setup, and Docker support across multiple distributions.

The PulseAudio part is relevant to Ravi because the skill notes that raw audio needs PulseAudio and a config file even in headless environments. The sample is at https://github.com/zoom/meetingsdk-linux-raw-recording-sample.